**Q: Our deploy pipeline runs a smoke test against every new workspace as soon as it exists. OK to leave that on for the one we're preparing for EFS? No Legacy ZDR here.**

Disable it for this workspace until setup catches up. On Claude Platform on AWS, an organization without a Legacy Zero Data Retention (ZDR) arrangement creates its Enterprise Frontier Safeguards (EFS, in beta) workspace first, with the **Enterprise Frontier Safeguards** card unselected, and adds the bucket afterward. During that gap EFS isn't on yet, and you shouldn't send requests to the workspace. A smoke test counts as requests. Add the bucket, have an Organization Admin turn on EFS for the workspace in the Claude Console, and only then let traffic through.